**Checking a home-built storage adapter**

Tomasz maintains his company's internal database layer and has written a class that saves agent transcripts into it. He wants evidence that the class behaves the way the Claude Agent SDK for Python expects before other teams depend on it. His class is a third-party `SessionStore` adapter, meaning an implementation of the SDK's protocol for storing sessions.

Version 0.1.64 of the SDK added a conformance test harness for authors in his position. It covers 13 contracts and is found at:

```
claude_agent_sdk.testing.run_session_store_conformance
```

The same release added 9 async helper functions that work against a store, including `list_sessions_from_store`, `get_session_messages_from_store` and `fork_session_via_store`. Tomasz runs the harness against his adapter first. The teams building on it then use those helpers to list sessions, read a session's messages and fork a session through the store.